**A config validator that rejects too much**

A bakery franchise's operations tool validates agent settings before launching jobs that spread recipe-costing work over many helpers. The validator accepts only model names containing "opus", "sonnet" or "haiku", and it has just rejected `claude-fable-5-1`.

The validator is too narrow. These jobs are workflow runs in Claude Managed Agents (beta), in which the server executes a program that an agent wrote to run many agents. Besides several Opus, Sonnet and Haiku models, workflow runs support two more families:

- **Fable:** `claude-fable-5-2`, `claude-fable-5-1`, `claude-fable-5`
- **Mythos:** `claude-mythos-5-2`, `claude-mythos-5-1`, `claude-mythos-5`, `claude-mythos-preview`

Adding these seven identifiers to the validator's allowed list lets `claude-fable-5-1` through, along with the other supported Fable and Mythos models.